# Troubleshooting Create Deployment requests in Managed Agents

These checks apply to `POST /v1/deployments` in the Claude API's beta Managed Agents.

**The request returns a 400 after you turn on async tools.** Setting `async_tools` to `{"type": "enabled"}` lets the agent continue working and answer messages while tool calls run. It requires every model the agent can use to support async tools, and one model without support produces the 400. Omit the parameter to get the default, `{"type": "disabled"}`, in which the agent waits for tool results.

**The request is rejected when it includes a `budget`.** A budget is a spend ceiling copied onto each session at creation, and it requires the deployment agent's model to have a public list price. For a multiagent roster, the whole roster is validated again each time the deployment fires and copies the cap, and that check also fails closed. Dropping `budget` leaves sessions uncapped.

**You suspect a missing or oversized field.** Confirm that `agent`, `environment_id`, `initial_events` and `name` are all present, since each is required. `name` takes 1 to 256 characters. `environment_id`, which points to the `environment` holding the sessions' container configuration, takes 1 to 128.

**You added a `system.message` to `initial_events`.** This event appends privileged context as a `role: "system"` turn. Check four rules:

- Only one is allowed per request.
- It must come last, directly after the `user.message`, `user.tool_result` or `user.custom_tool_result` it accompanies.
- Its content is text only.
- The model must accept mid-conversation system messages.